**`s3_object` resource (`BetaManagedAgentsS3ObjectResource`)**

An `s3_object` resource is one S3 object copied into the sandbox of a Managed Agents session (beta) on Amazon Bedrock. It differs from `s3_mount`, which mounts a whole S3 folder. In the session response, `mount_path` is the full path of the copied file in the sandbox, and `s3_uri` is the S3 object with `{session_id}` filled in. The resource also returns `id`, `region`, `created_at` and `updated_at`, plus `description` (what the file holds) and `instructions` (how the agent should use it), both null if unset.